**Case study: a small Git server on the office network**

An operator of self-hosted Claude Managed Agents wants sessions to use `scm.example.net`, a modest machine whose name resolves to a private address. She has two goals: make the host reachable, and keep agent traffic from overwhelming it.

Her first attempt lists the host in `git.allowed_hostnames` alone. That isn't enough. For any hostname outside `git.private_hostnames`, the server connects only to public addresses, and this host has none. She looks for an environment variable and finds that the setting is file only. It holds names that already appear in `git.allowed_hostnames`, written with no port.

Next she turns to load. One server carries up to `32` Git requests at once by default. She lowers `git.max_concurrent_transfers` to `4`, which is above the minimum of `1`. Because the setting describes one server, each of her two servers can carry four requests.

Finally she bounds the traffic of each session. `git.max_session_transfer_bytes` (`CMA_GIT__MAX_SESSION_TRANSFER_BYTES`) counts the bytes that one server carries for one session in both directions, and allows `8589934592` (8 GiB) by default. She picks 1 GiB.

```yaml
git:
  allowed_hostnames:
    - scm.example.net
  private_hostnames:
    - scm.example.net
  max_concurrent_transfers: 4
  max_session_transfer_bytes: 1073741824
```

She restarts the servers and confirms that they started. A week later, a session that downloads several large repositories reaches the limit, and the server refuses its next Git requests with a `403`. She tells the team two things about that status. The count restarts at zero whenever a sandbox picks up the session, so a long-lived session can move more than 1 GiB overall. The value can also be changed: `0` means no limit, and any other value must be `1048576` or more.